Someone at a plant who asks "how did we do yesterday" or "what do I take into the production meeting" is making the kind of request that one Claude for Manufacturing skill is written for. The same holds for "what's late," "what's our OEE" (overall equipment effectiveness), "downtime report," "production report" and "morning report." All seven phrases are the stated triggers for `daily-production-report`, the skill that assembles the plant's morning production report.